**What goes on the page when I turn a Zebra BI data story into a Claude artifact?**

The `story-artifact` skill, part of the Zebra BI plugin for Claude, converts a data story into one shareable Claude artifact page that includes its Zebra BI charts. That page holds four things:

- the key message
- the KPIs
- a section for each supporting message, shown with its chart
- where to look next

A story with three supporting messages would therefore get three such sections, each carrying its own chart, all on the same page.